**A scheduled summary that never gets sent**

Ravi, an engineering manager, has a task that runs in the cloud each morning and should email a status summary to his team. Some days it sits waiting, and other days it ends with no email.

The likely cause is the setting on the Microsoft 365 connector's sending tool. Scheduled tasks in the cloud may wait for approval, or finish without the tool, when it's on Always ask.

With the tool set to Always allow, Claude may use it without asking anyone first. That includes "Automatically approve" mode and some scheduled tasks, such as a cloud scheduled task set to "Automatically approve" or a Claude Code routine. Mail could then go out under Ravi's name unreviewed. On Team and Enterprise plans, his choice of Always allow for `outlook_send_mail` may first depend on an admin's setting.